The preserved-thinking check, which some Claude models run, ties each thinking block to the conversation that produced it. On those models, editing `system`, `tools` or earlier messages invalidates the model's earlier reasoning as well as the prompt cache. The same edits cause both problems, so one discipline covers both: keep `system` and `tools` fixed for the session and treat `messages` as append-only. Which models are checked changes with releases, and the Preserved thinking documentation page lists them.